**Only sessions, or agent and environment calls too?**

*Since transcripts live in sessions, I've been assuming the retention limits on Managed Agents concern the sessions route and nothing else. Is that accurate?*

The scope is wider than that. The data handling status of Claude Managed Agents (beta) applies to three endpoints:

- `/v1/agents`
- `/v1/sessions`
- `/v1/environments`

For all three, the status reads the same way. They are not eligible for zero data retention (ZDR), with an exception for self-hosted Managed Agents under Legacy ZDR, and they are not eligible for HIPAA. A call to the agents or environments path therefore falls under the same terms as a call to the sessions path.